**Troubleshooting Claude Code deployment jobs that use MCP tools**

**A slow tool times out.** Claude Code allows an HTTP MCP server 60 seconds by default to start responding. A `status` tool that waits up to five minutes needs more. Set `timeout`, in milliseconds, on the server's entry under `mcpServers` in the project's `.mcp.json`, next to `type`, `url` and `headers`:

```json
"deploy-staging": {
  "type": "http",
  "url": "https://deploy.example.com/mcp/staging",
  "headers": { "Authorization": "Bearer ${DEPLOY_STAGING_TOKEN}" },
  "timeout": 600000
}
```

That value is ten minutes. The same limit covers the server's `release` and `rollback` tools, so raise it when either can take longer.

**A server refuses the job.** Every environment's server reads its own token variable. Confirm that the variable in the `Authorization` header is one the job holds. A staging job being refused by the dev or production server is the intended result.

**A tool call is denied with no prompt.** Under `--permission-mode dontAsk`, any call that would have prompted is denied instead, which keeps the job from waiting on an answer. The tool must be on the allowlist, or a PreToolUse hook must approve the call.

**`--allowedTools` has no effect.** Check whether the runner carries managed settings with `allowManagedPermissionRulesOnly`. Claude Code ignores the flag in that case, and the tools the job needs have to be allowed in the managed settings.

**The hook or servers aren't picked up on a managed runner.** With `allowManagedHooksOnly`, define the deployment hook in the managed settings. With `allowManagedMcpServersOnly`, put the deployment servers on the managed allowlist.